An operations manager at a law firm files every piece of work under a number that identifies the client and the matter. He wants the firm's work in Claude labeled the same way, without inventing a second numbering scheme for staff to memorize.

Project tags covers this for eligible Claude Enterprise organizations. The feature lets people tag projects, chats, and sessions with a code their organization already uses. Anthropic gives two examples of such codes: a charge code and a client-matter number. The second is what this firm already has, so its existing numbers can serve as the labels.

Setup starts with an Owner, who selects Create tag in Organization settings > Organization > Tags. For chats and sessions that sit outside projects, an Owner can also let people apply tags there.